For a meetup talk about his crossword-hint bot, a hobbyist is making a slide that compares the dated versions of Claude's web tools. He wants one column for data retention and assumes that a single yes or no covers all rows.

On the Claude API, eligibility for Zero Data Retention (ZDR) differs by tool version:

| Tool version | ZDR-eligible |
|---|---|
| `web_search_20250305` | Yes |
| `web_fetch_20250910` | Yes |
| `_20260209` and later, with dynamic filtering | Not by default |

Dynamic filtering is the reason for the last row. It relies on code execution internally, and that removes default eligibility. Setting `"allowed_callers": ["direct"]` on such a tool disables dynamic filtering and is the way to use it with ZDR.

The web fetch row needs a footnote. A ZDR-eligible configuration does not bind outside sites: a publisher whose page Claude fetches might retain any parameters passed to the URL.